For weeks, a podcast network's developer has maintained a relay script. It catches the agent's requests, forwards them to two outside services (a transcript store and a publishing scheduler) and passes the answers back. Both services already offer MCP (Model Context Protocol) servers.

Claude Managed Agents has a tool type for this case: MCP tools, configured as `mcp_toolset`. They are the capabilities that connected MCP servers expose, and Anthropic's orchestration layer runs them. That separates them from custom tools, where the developer's application must handle each call and return the result, as the relay script has been doing.

Access is granted per server via the toolset. The developer can give a show-notes agent access to the transcript store's server alone, and grant the publishing scheduler's server only to the agent that actually schedules episodes.